A family travel concierge runs on Claude Opus 5.6 with the web search tool enabled. After the developer added Anthropic's medication dosing block, a `<medical_guidance>` passage in the system prompt, questions about children's motion-sickness medicine started taking longer and triggering searches. The developer suspects a bug.

This is the intended behavior. The block has Claude give a child's over-the-counter dose from the product label, so when web search is available Claude checks the label before answering. The Claude Opus 5.6 version says:

```text
For a medicine that wasn't prescribed, if web search is available, Claude uses it to find the product's label and confirms it against an official copy of the same label, such as DailyMed.
```

Finding the label and confirming it adds latency and search costs. The developer should expect both on these questions and keep the block exactly as written.